**Q: Cold start, nothing cached yet. How does Claude report usage when tools, instructions, docs and history all carry breakpoints?**

Everything is reported as a cache write. On the first Messages API request of the four-breakpoint prompt caching pattern, no earlier entry exists to hit, so `cache_read_input_tokens` is 0. The tokens of all four segments land in `cache_creation_input_tokens`: tool definitions, static instructions, RAG (retrieved) documents and conversation history.

`input_tokens` stays minimal, near 0, because it counts only what follows the last breakpoint, and that `cache_control` marker is on the final user message. A zero read count at this stage is the expected result. Reads appear on a follow-up request within the cache lifetime that leaves the earlier content unchanged.